**`pause_turn` with Agent Skills**

`pause_turn` is a `stop_reason` value in the Claude Messages API. In a request that uses Agent Skills, which are folders of instructions, scripts and resources run through the code execution tool, it means the API paused a long-running Skill operation. Some Skill work needs more than one request to finish. To let Claude continue its turn, pass the paused response back as-is in a subsequent request, along with the response's container ID in the `container` parameter.